After telling one Claude Code session to ignore notes from her other terminals, a mobile developer named Ileana runs `/status` to confirm it. The output looks the same as before, and the session still shows up when another terminal lists its peers. She suspects the change failed.

Nothing is necessarily wrong. A Claude Code session that refuses cross-session messages, through `crossSessionInbound` set to `refuse`, shows no visible change in its own `/status` or in the listings of other sessions on the same machine. Neither view can confirm the refusal.

The way to confirm it is to check the settings files that apply to that session. Ileana opens `.claude/settings.local.json` and finds `"crossSessionInbound": "refuse"`, and a `refuse` in that file applies over every other source.